**One job without the usual habits**

A science teacher wants help drafting a retirement toast. Claude has learned that he likes worksheets with numbered steps and plain vocabulary, which suits nothing about a toast, and he doesn't want this one-off to shape later lesson work.

In Claude Desktop on third-party (3P), where sessions run on the device, he can start a single task without memory, the notes Claude keeps about a user's preferences and corrections. In the message box of a new task, he opens the **+** menu and turns off **Memory**. Claude then neither uses nor updates memory in that task.

With Claude Desktop 20.3155.0 or later, he can do the same for a new chat. He doesn't need the **Use memory in sessions** toggle in settings, which is the broader pause control.